An operations lead has been asked to let AI agents work with her team's Amazon Web Services (AWS) setup. She has three practical questions: how many connections she must keep track of, how she can watch activity in numbers, and how she decides what is allowed.

The AWS MCP Server, a managed server that gives agents access to AWS through MCP, addresses each question. All of its capabilities are available through a single endpoint, which means documentation search, API calls, sandboxed Python scripts and curated skills are all reached at one address. That endpoint comes with CloudWatch metrics, which supply the measurements she wants. It also comes with IAM-based access controls, so permissions are governed through IAM, the system behind the AWS credentials that agents use to authenticate. She has one endpoint to deal with instead of one per capability.